Technical docs can be checked against rubrics and style guides just as code is checked with tests, and Anthropic holds that most kinds of work can be verified in some such way. In Anthropic's experience, the long-running agents that perform best are those with multiple means of verifying their output ahead of any human review. This finding appears in the lesson on building trust over time in Anthropic's article "Building effective human-agent teams," dated June 24, 2026.